**Streaming, chunking, presigned URLs: ruled in or out for MCP file uploads?**

Neither has been fixed by the charter. The Model Context Protocol (MCP) File Uploads Working Group is allowed to evaluate approaches such as streaming, chunked transfer, or presigned upload URLs during its design work. Whether any of them ends up in the initial SEP (spec proposal) or in a follow-up is for the working group to decide, and the charter places no constraint on that choice. So don't assume these techniques are promised for the first proposal, and don't assume they are excluded. What the charter does exclude is changing the transport layer or the session model.